Having prompts optimized and refined automatically, and getting recommendations for how to improve them, stood out to one engineering team working with Claude in Amazon Bedrock. Anthropic's case study, in which the company's CEO praises Claude 3.5 Sonnet for accuracy, lists this prompt improvement ability as something the engineers particularly valued. The team builds AI agents for customer support at Kodif.